**Does "Fix with Claude Code" change things without asking?**

*There's an "Open in" option on risk detection findings in self-hosted Claude Managed Agents. I'm wary of clicking it in case it edits my setup straight away.*

What **Open in** does is send a prompt. Under **Fix with Claude Code**, it passes a prompt for the fix either to Claude Code in the terminal or to Claude Desktop. That prompt asks Claude Code to do three things: confirm the finding (the single risky act that was spotted in the session), propose the smallest change, and wait for your approval.

You won't get a prompt for every fix. Those that change a memory or pause an agent don't have one.